**I'm new to reanalyzing public data. I assumed every dataset on GEO comes with raw sequencing reads I can download, but the bio-research plugin's Nextflow skill found no SRA runs for mine. Did I break something?**

Not necessarily, because the assumption is mistaken. Some datasets in NCBI GEO contain only processed data and have no raw sequencing reads. The nextflow-development skill in the bio-research plugin covers this case in its GEO/SRA data acquisition reference under "No SRA Runs Found". To check your study, run the `info` command of the skill's fetch script with your GEO accession in place of the placeholder:

```bash
python scripts/sra_geo_fetch.py info <GEO_ID>
```

If the output shows "Runs: 0", the dataset may not have raw data in SRA, the NCBI archive where the skill looks for sequencing runs.